Why not judge a Claude API saving on price alone? An unsuccessful attempt is not refunded by being cheap: the project pays for the tokens it consumed, pays again for the second try, and then bears the downstream consequences of the miss. A move to a lower-priced Claude model can thus lose money if that model fails the task. This threefold payment for a failure is the reason quality is assessed side by side with cost whenever spend is being cut.